Yuki's test script runs inside Claude Code sessions and calls a weather service with a key in an `X-Api-Key` header and a search term in the URL. A teammate asks which pieces of that call Anthropic sees, given that their traffic goes through a gateway they host.

That gateway is the self-hosted Agent Proxy, and before forwarding a request it sends Anthropic a check, which is a description of the request. The check carries details such as the method, host, and path. By default it also carries the query string and header values, including cookies and API keys in headers other than `Authorization`. The value of `Authorization` is omitted.

With the defaults, then, Yuki's search term and her `X-Api-Key` value are both part of the check. Today, checks don't include request or response bodies, so her JSON payload and the forecast are not in it.